**Skipping the credit token: what freedom do I get?**

*Say I don't bother with fallback credit after a Claude refusal. Am I still stuck with the permitted fallback models, and do I have to preserve the thinking history?*

Neither restriction applies. The permitted fallback models govern only two things: entries in a `fallbacks` list and retries that redeem fallback credit. Your own retry with no credit token can be sent to any model.

Earlier `thinking` and `redacted_thinking` blocks are also your call in that case, since you may leave them in or take them out. Keep them whenever the new model can read them. Some models can read Claude Haiku 5.5's blocks, for example, so after a Haiku 5.5 refusal check the model pair before stripping anything. Blocks that a model can't read are dropped by the API without an error.